**Q: I'm running a lunch session on getting good UI out of Claude. Anthropic's sample design snippet fills one slide. What further reading can I hand out?**

Anthropic points to two resources that go beyond the `<frontend_aesthetics>` system prompt snippet, its short sample for encouraging better frontend design.

One is a blog post on improving frontend design through skills, which serves as the detailed guide: https://www.claude.com/blog/improving-frontend-design-through-skills

The other is the full skill definition, kept in the `anthropics/claude-code` repository on GitHub at this path:

```text
plugins/frontend-design/skills/frontend-design/SKILL.md
```

The direct link to it on the `main` branch is https://github.com/anthropics/claude-code/blob/main/plugins/frontend-design/skills/frontend-design/SKILL.md.